**Credentials**, found in Claude under **Settings > Capabilities**, is where you save an API key ahead of time for a site that a Claude Science plugin uses. Select **Manage** next to **Credentials**, select **Add key** next to the site, paste your key, and select **Save key**. On Team and Enterprise plans, an Owner first turns on **API keys for plugins** in **Organization settings > Capabilities** and allows the site if it's waiting.